**How to carry a TRES Finance swap reprice from plan to verified result**

These steps follow `tres-asc845-swap-reprice-skill`, a skill in the TRES Finance plugin for Claude Code that reprices swap inflows under ASC 845 so that a clearing account nets to zero.

1. **Build the plan.** Run the primary script, `orchestrate_reprice.py`, from the skill's `scripts/` directory. It parses the MCP JSON, applies filters, prints a preview, and writes the plan and the mutations. It imports `reprice_swaps.py`, the core repricing engine, which is also usable on its own.

```bash
python3 orchestrate_reprice.py \
  --input /path/to/swap_reprice_input.json \
  --account-name "Swaps Clearing Account" \
  --output /path/to/reprice_plan.json \
  --mutations-output /path/to/reprice_mutations.json
```

2. **Get explicit confirmation.** The skill forbids Claude from running any mutation until the user has explicitly confirmed.

3. **Write the new values.** For each inflow subtransaction, execute the mutation below with variables from `reprice_mutations.json`. Pass `newFiatValue` as a string, matching its `String!` type.

```graphql
mutation SetManualFiatValue($id: ID!, $newFiatValue: String!, $currency: String) {
  setManualFiatValue(id: $id, newFiatValue: $newFiatValue, currency: $currency) {
    subTransaction {
      id
      fiatValue
      isManualFiatValue
    }
  }
}
```

Each call returns the subtransaction's `id`, `fiatValue` and `isManualFiatValue`.

4. **Verify.** The workflow does not end with the last mutation. Its final step is to query the subtransactions again and re-aggregate them, confirming that the clearing account now nets to zero.